**Bug? `cache_missed_input_tokens` is bigger than `usage.input_tokens`.**

It isn't a bug: the two numbers can differ, and the first occasionally exceeds the second. Cache diagnostics on the Claude API attaches this integer to the four `*_changed` reasons (`model_changed`, `system_changed`, `tools_changed`, `messages_changed`):

```json
"diagnostics": {
  "cache_miss_reason": {
    "type": "system_changed",
    "cache_missed_input_tokens": 41850
  }
}
```

The value estimates how many input tokens fell after the divergence point, which indicates how much cacheable prefix was lost. Because it is derived from byte lengths before tokenization, it shows magnitude only and is not a billing number. It can tell you whether a miss was large or small, but don't reconcile it against usage.